An SRE watches Claude Code fetch web pages she considers irrelevant and wants that to stop now, without ending the session. A deny rule with a bare tool name does it. She adds `WebFetch` as a deny rule through `/permissions`, even in the middle of a turn, or by editing a settings file directly, and Claude can't call that tool from the next request on. `Bash` works the same way. The effect on the prompt cache depends on tool search, which is the default on supported models. With tool search active, the request's tool definitions don't change and the cached prefix, the reused start of the request, survives. When tool search is unavailable or disabled, Claude Code removes the definition, which invalidates the cache, and removing the rule later invalidates it again.